A data engineer asks Claude to read from the company's Cloud Storage bucket. The service account has the right roles, but Claude reports a 403 with this message from Google:

```
Request is prohibited by organization's policy
```

He considers granting broader roles as a workaround. His team connected the Google Cloud identity through Claude Tag's federated agent access, and a 403 with Google's own error body means the token exchange worked: Claude held a credential and the API refused the call. This particular text identifies the cause as a VPC Service Controls perimeter blocking the request, not a missing IAM permission or an OAuth scope. The fix is to add an ingress rule for that API to the perimeter, so he takes the error to the person who manages the perimeter and leaves the roles alone.